A founder is pricing a study app in which students upload lecture notes and quiz themselves with Claude. The cost spreadsheet has rows for uploading notes, listing a student's documents, removing old ones and asking questions, and the founder doesn't know which rows carry a charge.

With Claude Platform's Files API, which stores uploads for reference by `file_id`, the file operations of upload, list and delete are free. The charge comes when a file's content is used in a Messages API request, where it is billed as input tokens.

The first three rows therefore cost nothing, and the question row needs an estimate. A set of notes that is uploaded and never referenced in a message generates no input tokens. Notes referenced in thirty quiz requests contribute input tokens in those requests, even though the upload happened only once.